**Q: Someone on my team says the Messages API now separates thinking tokens from the rest of the billed output. Is that right, and did Anthropic announce it anywhere?**

Your teammate is right. Anthropic announced it in a claude.com changelog entry titled "See how many output tokens went to thinking," which is listed for the API account type. The entry states: "Messages API responses now break thinking tokens out of the output tokens you are billed for." In practice, the response's usage data includes `usage.output_tokens_details.thinking_tokens`, a count of how many billed output tokens were thinking tokens. For streamed responses, that figure comes only on the final `message_delta` event.